The advisor tool step in a migration to Claude Opus 5.6 depends on where your Messages API code starts. From Claude Opus 4.8, 4.7, 4.6, or Claude Sonnet 5, select a supported advisor and expect its advice to be encrypted. From Claude Sonnet 5.5 or Claude Sonnet 5.6, replace any Sonnet model that you name as an advisor, and do the same for any Sonnet model named as a fallback.